A seating-chart agent for an event venue trims reasoning to a fixed number of blocks before every call. The cutoff sometimes lands between two back-to-back reasoning blocks in one reply, and sometimes strips the reply that is still waiting on a guest-list lookup.

Two Claude API rules apply on models with preserved thinking, such as Claude Sonnet 5.6. First, thinking blocks in a turn that have no other block between them are checked together, so the trimmer must treat such a run as one unit and leave out all of it or none. Second, while a tool call is open, that turn's thinking should be sent back so that Claude completes the round with its reasoning. Anything the trimmer does remove should be the oldest blocks, the newest, or all of them, never ones in between.